Acceptance does not exempt a Model Context Protocol (MCP) proposal, or SEP, from pre-release merge restrictions, and neither does a vote that is still in progress. What counts is whether the change was merged before the restriction began; anything unmerged at that moment is bound by it. Work aimed at a future MCP specification release waits in its proposal branch or pull request until the current release has been published. The restrictions in question are the release freezes: soft freeze and hard freeze.